Knowing what to build and sticking with it is, in Anthropic's framing, what gives a founder an edge once anyone can build. Around that idea, Anthropic invited attendees to sit in as founders and technical leaders from startups built on Claude went through their bets, their judgement calls and their path from prototype to first revenue. This track was the Founder stage at Code with Claude: Extended Tokyo, scheduled for 11 June 2026.